The Console wizard is finished, and a developer at a board-game publisher has a page of IDs but no idea how to hand them to the rules-explainer app in her k3s cluster.

For Workload Identity Federation (WIF), which exchanges a pod's projected service account token for an Anthropic access token, the Anthropic SDK picks up its settings from five environment variables in the pod spec:

```yaml
env:
  - name: ANTHROPIC_IDENTITY_TOKEN_FILE
    value: /var/run/secrets/anthropic.com/token
  - name: ANTHROPIC_FEDERATION_RULE_ID
    value: fdrl_...
  - name: ANTHROPIC_ORGANIZATION_ID
    value: 00000000-0000-0000-0000-000000000000
  - name: ANTHROPIC_SERVICE_ACCOUNT_ID
    value: svac_...
  - name: ANTHROPIC_WORKSPACE_ID
    value: wrkspc_...
```

`ANTHROPIC_IDENTITY_TOKEN_FILE` holds a path, not a token: it points to where the projected token is mounted. The other four identify the federation rule, the organization, the Anthropic service account and the workspace. `ANTHROPIC_WORKSPACE_ID` is required when the rule covers multiple workspaces.